**Do I have to write dedupe logic for a multi-page Claude Code Analytics API export? We're a big org and the job makes many calls.**

Not on account of paging. The `/v1/organizations/usage_report/claude_code` endpoint offers cursor-based pagination for organizations with large numbers of users. The cursor, which you receive as `next_page` and return as `page`, encodes where the last record sat. Each pagination session also keeps a consistent data boundary, so data that arrives while your job runs won't make you miss a record or receive one twice.

Be careful about deduplicating on email or key name. One user or API key can legitimately have several records for a day, each for a different combination of dimension values, and those are meant to be added together.